# Budget briefing: cost items in Claude Code 2.1.354

Anyone tracking spend on Claude Code had three items to note in version 2.1.354, dated December 21, 2026.

**New default models.** The release listed these figures, with prices per Mtok (million tokens):

| Model | ID | Context | Price per Mtok |
|---|---|---|---|
| Claude Opus 5.6 | `claude-opus-5-6` | 1M | $4/$20 |
| Claude Sonnet 5.6 | `claude-sonnet-5-6` | 1M | $2/$10 |

Both took over as the default Opus and Sonnet on most plans and providers. Amazon Bedrock's Mantle endpoint, `bedrock-mantle`, did not have them yet.

**A dormant setting that started to cost money.** Fast mode for Opus 5.6 reached Google Cloud's Agent Platform (Vertex) and Claude Models on Google Cloud (Anthropic managed). On Agent Platform, `"fastMode": true` in `--settings` had been ignored by Opus 5.5. After the update it ran Opus 5.6 fast at twice the price in the `global`, `us` and `eu` regions. Runs with `-p` displayed no notice, which makes scripted jobs the place to check first. In the terminal on Agent Platform, `/fast` also began switching to Opus 5.6 where it can run fast.

**Limits for Code Review.** Admin settings for Code Review gained monthly spend limits at the repository level. They are optional and come in two forms. A default applies a limit to each repository, while an individual limit covers just one. Their purpose is to stop a single busy repository from consuming the budget. An admin who sees one repository far more active than the rest can limit that repository alone.